**Claude Enterprise user management: a part of the Admin API**

User management for Claude Enterprise (claude.ai) organizations is a subset of the Admin API, served under `https://api.anthropic.com/v1/organizations/`. Its member and invite endpoints are identical to those called by Claude Console (Claude Platform) organizations. Its group and custom-role endpoints sit in that same API but exist for Claude Enterprise only. The two organization types authenticate with different Admin API keys.